A workspace administrator wants quick proof that charting works before colleagues rely on it. The graphing skill in the claude-tag-data-viz plugin (GitHub repository anthropics/claude-tag-plugins) has a verification step for this: a minimal render with its `chartkit` library. The placeholder path stands for the real absolute path of the skill's `scripts/` directory.

```bash
python3 -c "
import sys
sys.path.insert(0, '/path/to/graphing/scripts')
import chartkit as ck
import matplotlib.pyplot as plt
c = ck.theme()
fig, ax = plt.subplots(figsize=(8, 4))
ax.bar(['A', 'B', 'C'], [10, 30, 20], color=c.accent, width=0.5)
ck.finish(ax, title='chartkit smoke test')
print(ck.save(fig, '/tmp/ck_smoke'))
"
```

The command loads the theme, draws three sample bars in the accent color, applies the title frame and prints the saved paths. Claude then confirms that a non-empty PNG was written, reads it back and checks that it renders correctly.